The `/workflows` command in Claude Code lists the session's running and completed dynamic workflows, the JavaScript scripts that orchestrate many subagents at once. It can be run at any time, because workflows execute in the background and leave the session responsive. Selecting an entry opens that run's progress view. If the session has only one run, the list is skipped and the run opens directly. A running workflow can also be stopped from the list without opening it: select it and press `x`.

```text
/workflows
```